The Zoom plugin's React Native Video SDK troubleshooting guide (anthropics/knowledge-work-plugins) describes an Android native build failure that occurs on Windows when the project sits in a deep path. The symptom is CMake or Gradle failing in native modules, for example with repeated `build.ninja` dirty/regeneration failures. As the fix, the guide says to move the project to a short path, clean the Android artifacts and rebuild from the new location. Its example of a short path is:

```
C:\temp\rn-video-sdk-example
```